**An exclamation mark read as a history reference**

An agent's command that contains `!` should reach the shell as written, without being taken for a pointer into command history. On a worker for a self-hosted Claude Managed Agents server, `histchars=` prevents that interpretation in the shell behind the `bash` tool. Tab characters face a similar risk from completion, which a file named by `INPUTRC` disables. That file must sit outside the working directory, beyond where the agent's file tools could rewrite it. To keep the shell from reading or writing a history file, set `HISTFILE=/dev/null`.